**`GET /health` in the Claude Cookbook hosting server**

`GET /health` is the liveness endpoint of `server.py`, the HTTP server that wraps a Python Claude Agent SDK research agent in the Claude Cookbook notebook "Hosting your agent". The route ships with the server, so you do not have to write one. Aim the orchestrator's liveness probe at it. With Docker Compose that means the `healthcheck:` setting, with Modal it means Modal's health checks, and with Kubernetes it means a `livenessProbe`.